An insurer preparing a Claude support chatbot typically has two kinds of prompt text: a few lines that give the assistant a role, and a larger body of facts about the company and its products. These go to different places in a Claude API conversation. The role description is sent as the system prompt. Everything else performs best inside the first `User` turn, even though placing it all in the system prompt may look like a neat way to keep instructions apart from the chat. That one exception is called role prompting.